Amazon Bedrock (bedrock-runtime) lists OpenTelemetry tracing for Claude's Messages API, with the status Available on all models, and has no entry for Managed Agents. The platform named simply Amazon Bedrock shows that same coverage. Moving a workload from one to the other leaves the set of traceable APIs unchanged. Among the AWS options, the one that lists OpenTelemetry for Managed Agents sessions is Claude Platform on AWS.